`results_url` is the field of a Claude API Message Batch object that points to the `.jsonl` file of results, and it is specified only once processing ends. In the example response for `POST /v1/messages/batches`, the URL is the batches path followed by the batch's `id` and `/results`:

```
https://api.anthropic.com/v1/messages/batches/msgbatch_013Zva2CMHLNnXjNJJKqJ2EF/results
```

Here `msgbatch_013Zva2CMHLNnXjNJJKqJ2EF` is the identifier of the example batch.